Claude Sonnet 5's capabilities can be summarized in four lines:

| Capability | Value |
| :---- | :---- |
| Input → output | Text and images → text |
| Context window | 1M tokens |
| Reliable knowledge cutoff | January 2026 |
| Training data cutoff | January 2026 |

Images are an input only, since the model writes nothing but text. Its two cutoff dates coincide; the reliable one marks the date through which its knowledge is most extensive and reliable.